Only one Haiku model, `claude-haiku-5-5`, can continue a stopped turn with a resumption token, while Opus has four that can: `claude-opus-5-6`, `claude-opus-5-5`, `claude-opus-5` and `claude-opus-4-8`. Three families contribute three models each. Fable has `claude-fable-5-2`, `claude-fable-5-1` and `claude-fable-5`. Mythos has `claude-mythos-5-2`, `claude-mythos-5-1` and `claude-mythos-5`. Sonnet has `claude-sonnet-5-6`, `claude-sonnet-5-5` and `claude-sonnet-5`. Together they are the supported models for Resumable Messages, a Claude Platform beta feature.